A film-production software vendor breaks scripts down into shooting schedules and runs one Claude Platform organization for North America and another for Europe. The North American team has finished its routing changes and wants to sign Anthropic's agreement alone while Europe catches up.

That plan can affect Europe. When organizations are linked, accepting the **Platform Zero Data Retention terms** in one of them can also turn on zero data retention (ZDR) in the others. European clients who aren't eligible could then get ZDR. A vendor that offers ZDR from more than one organization therefore separates eligible traffic from other traffic in every organization before any acceptance. The number of acceptances depends on linking: organizations that aren't linked each need their own. Once both regions have separated traffic, the vendor accepts in each organization unless the two are linked.